"Create an analytics dashboard" is Anthropic's example of a less effective prompt for current Claude models, including Claude 4.6 and later models and Claude Haiku 4.5. It names the task but never asks for more than the task strictly requires, and Claude should not be relied on to infer that wish from vague wording. The more effective version requests the extra scope outright:

```text
Create an analytics dashboard. Include as many relevant features and interactions as possible. Go beyond the basics to create a fully-featured implementation.
```